html-plan is a community plugin listed in the anthropics/claude-plugins-community repository on GitHub. Its output is an implementation plan delivered as one HTML page, and its README describes the result as "a plan you can read in a minute and answer in place." The repository that lists it is a read-only mirror of the community plugin marketplace. That repository is marked deprecated and will be archived and then deleted. Its notice directs people to claude.ai/plugins and warns that plugins installed from this marketplace may stop loading.